**Installing an Agent Skill: Claude Code, claude.ai and the Claude API compared**

Agent Skills are folders of instructions, scripts and resources, organized around a SKILL.md file, that give an agent domain expertise on demand. Anthropic suggests that anyone getting started first pick the surface they build on: claude.ai, the Claude API or Claude Code. Each of the three has its own installation method.

| Surface | How the skill is installed |
|---|---|
| Claude Code, personal skill | Place the folder in `~/.claude/skills/` |
| Claude Code, project skill | Place the folder in `.claude/skills/` |
| claude.ai | Upload the skill as a zip file |
| Claude API | Upload the skill through the Skills API |

Claude Code, Anthropic's coding agent, installs a skill by folder placement. Its two locations look alike, and the prefix tells them apart: the path that begins with `~/` holds personal skills, while the path without it holds project skills.

The other two surfaces take an upload. A custom skill reaches claude.ai as a zip file. A developer working with the Claude API sends the skill through the Skills API instead.

For each surface, Anthropic's article "Building agents with Agent Skills" names where to go next. Claude Code users are pointed to "Use Skills in Claude Code," and claude.ai users to the instructions on how to create custom skills in claude.ai. API developers are pointed to the Skills API itself.